# Questions and Answers: Fix the Request or Try Again Later?

These questions concern failed Claude API calls made with the Anthropic Python SDK, which signals each failure with a typed exception.

**Which failures call for a change on my side?**
`anthropic.BadRequestError` points to the request itself, and `e.message` holds the details. `anthropic.AuthenticationError` means an invalid API key, `anthropic.PermissionDeniedError` means a key without the required permissions, and `anthropic.NotFoundError` means an invalid model or endpoint.

**What should I check in a thinking budget?**
Start with the model. `budget_tokens`, the fixed token allowance for extended thinking, returns a 400 on Opus 4.7+, Sonnet 5+ and Fable / Mythos 5/5.1/5.2. Older models that predate adaptive thinking do use `thinking: {type: "enabled", budget_tokens: N}`. There N has a minimum of 1024 and must stay below `max_tokens`.

**How long should I wait after a rate limit?**
Catch `anthropic.RateLimitError` and read the number of seconds from the `retry-after` response header, using 60 if it is missing:

```python
try:
    response = client.messages.create(...)
except anthropic.RateLimitError as e:
    retry_after = int(e.response.headers.get("retry-after", "60"))
except anthropic.APIStatusError as e:
    if e.status_code >= 500:
        print("Server error. Retry later.")
    else:
        print(e.message)
```

**Why does `APIStatusError` come second?**
It handles whichever API errors the specific clauses, such as `BadRequestError` and `RateLimitError`, have not caught, so it belongs after them. Status codes from 500 upward mark server errors worth retrying later. Other codes are explained by `e.message`.

**What if the network is the cause?**
The SDK raises `anthropic.APIConnectionError`, and the internet connection is the thing to check.